A contractor's laptop goes missing at an architecture firm, and it may have held the token for the link between Claude and the firm's drawing catalog. The containers are already stopped, but the developer wants the token itself to stop working.

Archiving is the action that does this for MCP tunnels on Claude Platform, a feature in research preview. When a tunnel is archived, its tunnel token is invalidated and its domain is detached.

There are two ways to archive. In the Claude Console, the developer archives the tunnel from the **MCP tunnels** list. The same can be done over the API. In a suspected breach, archiving is the third step, after stopping the stack and detaching the upstream MCP servers, and service later returns on a freshly provisioned tunnel.